The error handler in a knitting-pattern converter branches on HTTP status, with a separate code guessed for each way a spending limit might be refused. Only one branch ever fires.

That is expected with Managed Agents session budgets (beta), the hard per-session spend caps on Claude Platform, because every budget-related rejection has status 400. The five cases are:

- An event that starts work, such as `user.message`, arrives while the session is at or over its budget.
- The cap is set at or below the session's consumed list cost, meaning its usage priced at public list rates.
- A budget is added to a session created without one, or re-added after removal.
- `amount` is not a positive whole number of cents, or `currency` is not `USD`.
- A budgeted create references a model with no public list price.

The status alone cannot tell these five cases apart.